**One request or all of them: choosing where a header override goes in Python**

The scope of a header override decides where it is written. If every Claude API request from a client needs the custom value, the Anthropic Python SDK takes it in the constructor as `default_headers`:

```python
from anthropic import Anthropic

client = Anthropic(
    default_headers={"anthropic-version": "My-Custom-Value"},
)
```

If a single request needs it, the same dictionary goes to that call, for example `client.messages.with_raw_response.create(...)`, under the name `extra_headers`. The narrower scope does not remove the risk. Replacing a default header at either level might produce incorrect types and undefined behavior in the SDK.